**Can I raise the time limit on a Claude API request to two hours? My report generator sometimes needs that long.**

No, the limit can only be lowered. The server timeout, meaning how long the Claude API works on one request, is 60 minutes by default. The top-level `server_timeout_minutes` field shortens it and accepts an integer from 15 to 60. It's part of the Resumable Messages beta, so send the beta header `resumption-2026-10-08` with it.

```json
{ "server_timeout_minutes": 20 }
```

For longer work, enable Resumable Messages and resume the turn when a `server_timeout` stop returns a resumption token. On Claude Models on Google Cloud (Anthropic managed), a request can end after 30 minutes with no token, so choose 15 to 29 there.